To add a new service account to an organization through the Claude API, or to see which service accounts exist, a caller first needs an OAuth access token carrying the `org:admin` scope, because Admin API keys are not accepted for either task. Creating one is done with `POST /v1/organizations/service_accounts`, the Create Service Account endpoint. Seeing the existing ones is done with `GET /v1/organizations/service_accounts`, the List Service Accounts endpoint.